**Making Claude a hands-on CrowdSec operator**

Someone who wants Claude's help running CrowdSec, from the first install through configuration, daily operation and debugging, can find a skill for that job in the Claude marketplace. Turning Claude into a hands-on CrowdSec operator is the aim stated in its listing, which classes it as an operational skill. The plugin appears in the marketplace under the name CrowdSec.